**Storage quota handling in Claude for M365**

Claude for M365 keeps its data in the browser profile, which has a storage quota. When the quota runs out, the add-in deletes the oldest conversations to make room. Office on macOS and Safari are exceptions, and no conversations are deleted this way in either. There, a conversation that no longer fits stops being saved, and messages added after its last save are not kept.